Between appointments, Hana reviews customer replies for her salon's retail side on her phone. When a draft refuses someone's refund, she wants to see quickly what the refusal rests on and how to overrule it.

The ticket-deflector skill in Anthropic's Small Business plugin handles this in its refund-denial example by attaching a note to the draft shown to the owner. The note names the policy under which the refund was declined, names the help-centre article behind the alternative remedy, and offers a redraft if the owner wants an exception. In the sample, about a stand mixer, it reads:

> [Note: Refund declined per the 60-day policy. Warranty claim offered per the appliance warranty article. If you want to make an exception for her, tell me and I'll redraft.]

The redraft offer follows the example's rule that any exception is the owner's call, made after reading the draft.